**Was the enterprise IdP flow for MCP only a paper design, or did somebody build it? I'd like code to look at.**

Somebody built it. SEP-990, the Model Context Protocol (MCP) proposal created on 2025-06-04 for enterprise identity provider (IdP) policy controls during OAuth flows, cited an end-to-end implementation at https://github.com/oktadev/okta-cross-app-access-mcp. It also reported that MCP implementations with some partners were in progress.

Those statements describe testing as the proposal reported it. SEP-990 is Final and preserved as a historical record of the accepted design, with no changes made after finalization reflected in it. When you read that code as a reference, compare it with the current MCP specification and its changelog, which are authoritative.